Before educators and staff can receive access through their U.S. K-12 school or district, an administrator has three things to complete. One is verification, another is acceptance of the K-12 terms together with the student data privacy agreement, and the third is connecting single sign-on and the email domain of the school or district. These steps set up Anthropic's Claude for Teachers for the organization.